**My session hit its budget mid-workflow. Is the run dead?**

*I assumed that reaching the budget kills whatever the agent launched, so I was about to start over. This is Claude Managed Agents with dynamic workflows.*

Don't start over, because the run is paused. In the Claude Managed Agents beta, a workflow run (one execution of a program the agent wrote to coordinate many agents) goes from running to idle when the session's budget is reached. Raise the budget or remove it, and the run goes back to running.

There is one exception: if an interrupt paused the run too, changing the budget doesn't make it run again. The run's lifetime also keeps passing while it's paused, so a run left idle can end with `timeout_error`.